Reading an ID is enough to tell which level of Claude Managed Agents memory an object sits at. Working from the inside out, a snapshot taken when a file changes belongs to that file and is prefixed `memver_`. The file belongs to a store and is prefixed `mem_`. The store belongs to the workspace and is prefixed `memstore_`. In this public beta feature the three are named memory version, memory and memory store.